# Questions from script authors: credential helper input and output in Claude Desktop on 3P

A credential helper is the executable that Claude Desktop on 3P runs to obtain a token for its inference provider.

*Can the helper return more than a token?*
Yes. A helper that also supplies request headers prints a JSON object with `token` and `headers`:

```json
{ "token": "...", "headers": { "X-Org-Route": "prod" } }
```

*What if `inferenceCustomHeaders` already sets `X-Org-Route`?*
The helper's headers are merged on top of `inferenceCustomHeaders`, and on a conflict the helper wins. With the output above, requests carry `prod`.

*May the script print a progress message before the JSON?*
Not on stdout. That stream must hold exactly one bare token or exactly one JSON object, free of banners, prompts and log lines, and the exit code must be `0`. Progress messages belong on stderr, which Claude Desktop logs for diagnostics and otherwise disregards.

*Can the script call `aws` or `gcloud` by name?*
It can. Besides the app's launch environment, the helper's `PATH` contains the user's login-shell `PATH` and standard install locations. This holds even when the app was opened from the Dock or Finder and not from a terminal.

*An older script checks `CLAUDE_HELPER_MANUAL_RUN`. Is that variable still set?*
It is a legacy variable that is still set to `1` when `CLAUDE_HELPER_CONTEXT` equals `setup-test`, the value used for the connection test in the in-app configuration window. It serves scripts written before `CLAUDE_HELPER_CONTEXT` existed. A new script should branch on `CLAUDE_HELPER_CONTEXT`, which is set on every run.